**When a job can only be done by hand in a GUI**

Some jobs have no terminal equivalent. A modal clips on small windows and someone must resize, screenshot, fix the CSS, and recheck. A new Swift menu bar app needs each control clicked. A hardware control panel, a design tool, the iOS Simulator, or a proprietary app offers neither a CLI nor an API. Claude can take on these jobs through computer use in the Claude Code CLI. It runs in interactive sessions on macOS 14 and up, with Team and Enterprise access in public beta alongside Pro, Max, and Ultra availability.